A support tooling lead watches her AI agent stall on a customer complaint, and her first instinct is to narrow what it may do. Ramp tries to go the other direction, according to its CTO, Rahul Sengottuvelu, speaking with Boris Cherny of Anthropic in Office Hours. When the model or its harness (the system built around it) shows a shortcoming, Ramp has tried its best to give the model more tools, more context and more agency.

The goal, he said, is almost being able to treat agents like a coworker, one who can be asked "can you go figure this out?" when an exception pops up or a customer complains of an issue. Ramp wants its models to reach the right systems at the right level of access, and Sengottuvelu said that wanting this simple goal lets the team work out what access to provide.